**Skipping `.mcp.json` servers in Claude Code's dispatched sessions**

You may want background sessions dispatched from Claude Code's agent view, a research preview feature, to use MCP servers you name on the command line and leave out those configured in places like `.mcp.json`. Supply the servers you want through `--mcp-config`, which takes a config file or a JSON string. Then add the flag that skips the configured servers, `--strict-mcp-config`, to the same `claude agents` command. Setups with a managed MCP file (`managed-mcp.json`) need to be considered separately.